**Hi all! Our dashboard ingests XML reports, and I've been describing the tags to Claude in a long paragraph. Is there a neater way to ask?**

Show Claude the whole structure instead. Write "Structure the report like this:" and follow it with a full template holding placeholder values, which Claude then fills in:

```text
Structure the report like this:

<report>
    <summary>
        <metric name="total_revenue">$0.00</metric>
        <metric name="units_sold">0</metric>
    </summary>
    <top_products>
        <product>
            <name>Product Name</name>
            <revenue>$0.00</revenue>
        </product>
        ...
    </top_products>
</report>
```

Values such as `$0.00`, `0` and `Product Name` stand in for the real content. The `...` after the closing `</product>` tag marks an element that repeats, so the finished report can list several products. Include every section you want in the template, since precisely defining the format is how you get Claude to follow each formatting element you require.